At a university, the security team keeps discovering weak spots on staff computers and handing tickets to the IT team, which installs the fixes weeks later using different tools. The manager of both groups wants discovery and repair to happen in one place with less manual handoff. Tanium Cloud's Claude Marketplace listing addresses this directly. It says the product can find and fix three kinds of problem autonomously: vulnerabilities, misconfigurations, and missing patches. Autonomous action covers both steps in that claim, the finding and the fixing. The listing describes the result as "converging IT operations and security on one platform," meaning that the two teams' work on these issues takes place in Tanium Cloud. This capability is stated as the listing's claim for the product.